**I'd like Claude Code to kick off work when something happens on GitHub, and I power my machine down every evening. Can a local scheduled task in the Desktop app handle that?**

A local task is the wrong fit on both counts. It runs on your machine and fires only while the Desktop app is open and the computer is awake. Create a cloud scheduled task instead (these were formerly called routines). A cloud task runs even when your computer is off, and it can start on a GitHub event or an API call.

There are trade-offs. A cloud task works from a fresh clone with no access to your local files, and its minimum schedule interval is 1 hour.